`computer_20250124` is one of the older computer use tool types that Claude Opus 5.6 does not accept, and `computer_20251124` is another. A Messages API request that declares either of them, or any other version earlier than `computer_toolset_20260801`, fails with a 400 error. On the Claude API, the error names the rejected type, and its message begins like this:

```text
'claude-opus-5-6' does not support tool types:
```

The fix is to declare the `computer_toolset_20260801` toolset and update the agent loop for it.